**Q: This is driving me a little crazy. On Windows I ran `claude plugin uninstall` at project scope, it reported success, and Claude Code still lists the plugin. Did the uninstall lie to me?**

It did remove a record, but there were two. At project or local scope on Windows, `installed_plugins.json` can hold two install records of the same plugin for one project folder, each spelling the folder's path differently. One uninstall removes one of them, so `claude plugin list` and `/plugin` still show the other.

You can confirm this from your shell:

```shell
claude plugin list --json
```

The leftover row has a `projectPath` spelled differently from the folder where you ran the uninstall, such as `c:\work\app` for `C:\work\app`. On v2.1.295 or later, repeating the same uninstall from the same folder removes it.